**Q: I turned on streaming in the Claude Agent SDK and I'm also asking for structured JSON. What will show up in the stream?**

Once partial messages are enabled, through `include_partial_messages=True` in Python or `includePartialMessages: true` in TypeScript, the structured JSON streams as the input of a tool call. You see it as `content_block_delta` events whose delta type is `input_json_delta`, each carrying a fragment of text in `partial_json`. None of those fragments has been validated. The validated result appears in one place only, the `structured_output` field of the final `ResultMessage`. This is a known limitation of using structured output together with partial message streaming.